**The Bootstrap config URL card in Claude Desktop**

The **Bootstrap config URL** card, in the **Source** section of Claude Desktop's configuration window, is where an admin workstation is pointed at a bootstrap server (the HTTPS endpoint that returns user configuration) for PKCE sign-in. The Issuer URL and Scopes below are for Microsoft Entra ID.

| Field | Value |
| - | - |
| Bootstrap config URL | `https://YOUR_BOOTSTRAP_HOST/user/bootstrap` |
| Client ID | `YOUR_CLIENT_ID` |
| Issuer URL | `https://login.microsoftonline.com/YOUR_TENANT_ID/v2.0` |
| Scopes | `openid offline_access YOUR_CLIENT_ID/.default` |
| Redirect port | empty for Entra; set for Okta |

The last four fields belong to the Bootstrap OIDC parameters.